Users of Fatima's invoicing integration sometimes see an empty rectangle in Claude where her invoice editor should be, with no way to continue.

Her panel is an MCP App view that loads the editor in an `<iframe>`. The view should choose its content from the list of origins Claude reports, read in its script from `app.getHostCapabilities()?.sandbox?.csp?.frameDomains` once `app.connect()` resolves. There are three cases:

* **Empty, or not covering the editor's origin**: show a fallback, such as a button that sends `ui/open-link` to open the site.
* **Missing**: Claude hasn't reported what it allowed. Load the `<iframe>` and leave the fallback visible.
* **Covering the origin**: load the `<iframe>`, again leaving the fallback visible. The editor's site must also let Claude frame it.

Fatima's fallback button therefore stays on screen in all three cases, and the `<iframe>` is added in the last two.